**Q: First time writing a skill for a repo that I'll mount in Claude Managed Agents. What goes at the top of `SKILL.md`?**

Start the file with YAML frontmatter, a block between `---` lines, carrying two fields: `name` and `description`. The instructions come after it. The `cookbook-audit` skill opens like this:

```markdown
---
name: cookbook-audit
description: Audit an Anthropic Cookbook notebook based on a rubric. Use whenever a notebook review or audit is requested.
---
# Cookbook Audit
...
```

Save yours as `.claude/skills/<skill-name>/SKILL.md` at the repository root. When a Claude Managed Agents session (beta `managed-agents-2026-04-01`) on an Anthropic-hosted `anthropic_cloud` environment mounts the repository, the skill's name and description go into the agent's system prompt along with its sandbox path.